**Pairing notes: giving a batch job an Okta identity for the Claude API**

Two engineers sat down to plan how a batch job would call the Claude API through Workload Identity Federation (WIF), the mechanism that exchanges a token from an identity provider for Anthropic access.

The newer engineer asked what represents the job inside Okta. Her colleague opened the Okta Admin Console and created an app integration of type **API Services**, the OIDC machine-to-machine kind, and copied down the Client ID that Okta generated. He warned that her menus might differ from his, since navigation depends on the org configuration and the admin console version.

She then asked how the job proves to Okta that it is this app. He chose **Public key / Private key**, which is the `private_key_jwt` method, and registered the job's public JWK. This is the typical choice, he said, because it leaves no shared secret to store. A client secret is also possible in an environment that can keep one securely.

Next they traced a run. The job authenticates to Okta and requests a token from the `/v1/token` endpoint with the OAuth 2.0 `client_credentials` grant. Okta returns a signed JSON Web Token (JWT), and the job hands that JWT to Anthropic in exchange for a short-lived access token. She wrote down that the job's host must reach two destinations: Okta's token endpoint and `api.anthropic.com`.

His last remark concerned Demonstrating Proof of Possession (DPoP). To follow Anthropic's Okta example, they might have to switch off the app's DPoP requirement. That example is one configuration among several, so they agreed to check the production setup against the company's security requirements and practices.